**Q: Isn't /system-design a fixed command? Our architecture reviewers always ask the same questions and I'd like those built in for all our tech leads.**

It isn't fixed. A plugin skill such as the Engineering plugin's /system-design is a starting point that you can customize, or you can save what you did in a task as your own skill. A few minutes of conversation in Claude Cowork is enough:

```
Make what we've done in this task so far into a skill, or edit the /system-design skill with my feedback.
```

Once the customized skill carries your template, prior-art sources and reviewers' standing questions, share it with teammates. Every tech lead's RFC then arrives in the same shape, and architecture review can spend its time on the decision instead of formatting.